**Q: I'm new to the Claude Platform. Does the Compliance API have anything for handling content that Anthropic flags, and where do those endpoints live?**

Yes. The beta Compliance API on the Claude Platform (platform.claude.com) has review endpoints under `/v1/compliance/review/`, covering three resources. Review cases can be listed, read one at a time and responded to. Review notices, which are Anthropic's notices to organizations, can be listed and read. A review item is a message that Anthropic flagged for your organization to review, and it is fetched by ID.

```
GET  /v1/compliance/review/cases
GET  /v1/compliance/review/cases/{case_id}
POST /v1/compliance/review/cases/{case_id}/respond
GET  /v1/compliance/review/notices
GET  /v1/compliance/review/notices/{notice_id}
GET  /v1/compliance/review/items/{item_id}
```